# Questions and Answers: Studying from Claude's Inline Visuals

**What is an inline visual?**
It is a diagram, chart or interactive element that Claude builds within a chat answer, tailored to the exact question and tied into the surrounding explanation. It helps most when a concept has moving parts that text cannot convey, such as a planet trading speed against distance along its orbit.

**Is it the same thing as an artifact?**
No. Rather than arriving as a full artifact, the visual streams into the place where the reply's text would have gone, and the chat carries on. You can turn it into one by hovering over the visual and choosing Save as Artifact.

**When should I use Save as Artifact, and when Copy as image?**
Both options appear on hover. Choose Save as Artifact when you expect to reopen the sliders or want the visual beyond this conversation, because it preserves the interactive version. Choose Copy as image when a picture next to the concept in your notes is all you need.

**Can I get written notes too?**
Yes. Once you have worked through the visual, ask Claude to write up what clicked. It gives you a paragraph that you can edit into your notes.

**How do I test whether I really understood it?**
Ask Claude to turn the explainer into a quiz. It reuses the same panels and questions you about what they show. With an orbit visual, it asks what happens at different points in the orbit, you answer, and it reports what you got right.